The Claude Cookbook RAG guide, published July 2, 2024, needs two API keys before it can run: one from Anthropic and one from Voyage AI. The two keys correspond to the two providers in its Retrieval Augmented Generation system. The Python notebook interacts with Claude through the `anthropic` library and generates embeddings through the `voyageai` library.